**Where `/plugin` lists "You should know"**

`/plugin` in Claude Code v2.1.287 or later lists the built-in "You should know" mod if it is available for your organization and you connect to the Claude API directly with a claude.ai account or a Console API key. It isn't listed when you connect through an LLM gateway or a Claude apps gateway, or when your key comes from an `apiKeyHelper`. A direct connection isn't always enough: the mod is also absent in a session that doesn't fetch the feature flags it depends on, such as one with `DISABLE_TELEMETRY` set, and in a first session after an install or upgrade whose flags haven't arrived yet.